**Q: I planned a whole Spotify analysis in Claude around a metric that turned out not to be there. How do I avoid a repeat?**

Ask what's available for the company before you design anything. Requesting data that doesn't exist, or that isn't available through Claude's current integrations, can derail a financial analysis, which is what happened to yours. A one-line check at the start handles it:

"What operational metrics does Daloopa have for Spotify?"

The question names the integration (Daloopa, which focuses on SEC filings and fundamentals), the kind of data you need and the specific company. With Claude's answer in hand, you can choose metrics that are really there and avoid building the analysis around unavailable data.